**`IZoomVideoSDKVirtualAudioSpeaker` (Zoom Video SDK for Linux)**

`IZoomVideoSDKVirtualAudioSpeaker` is a virtual audio speaker meant for headless use, as the Zoom plugin's Linux API reference in anthropics/knowledge-work-plugins describes it. Each of its three callbacks receives an `AudioRawData*`, the SDK's raw PCM audio object. They cover mixed audio, one-way audio and shared audio. Only the one-way callback has a second parameter, an `IZoomVideoSDKUser*` named `pUser`.

```cpp
class IZoomVideoSDKVirtualAudioSpeaker {
public:
    virtual void onVirtualSpeakerMixedAudioReceived(AudioRawData* data_) = 0;
    virtual void onVirtualSpeakerOneWayAudioReceived(AudioRawData* data_,
                                                    IZoomVideoSDKUser* pUser) = 0;
    virtual void onVirtualSpeakerSharedAudioReceived(AudioRawData* data_) = 0;
};
```